**I figured screenshots were the cheapest way for Claude to see a webpage, since dumping the page structure sounds enormous. Am I wrong?**

Often, yes. With Claude's browser use tool (`browser_toolset_20260801`), a `read_page` call returns the accessibility tree, and for a typical page that read frequently uses fewer input tokens than a screenshot. It also supplies element references such as `ref_2` that Claude can act on right away.

Large pages can be narrowed down. Calling `read_page` with `filter: "interactive"`, or with the `ref` of a container element, returns a focused subtree. A good default is to scope the read and check the tree before taking a screenshot. Choose `screenshot` when the task depends on visual layout, images, or rendering state.